**Can I pipe the agent's running commentary through `send_to_user`?**

*I'd love a live feed of everything my Claude Fable 5 agent is mulling over, and this tool already prints to my UI.*

Keep that material out of it. `send_to_user` is a client-side tool for content the user must read exactly as written during a task, such as a partial deliverable or a direct answer. Narration and internal reasoning don't belong there, and over-calling the tool for content that isn't user-facing defeats its purpose. State the limit in your system prompt:

```text
Use send_to_user only for user-facing content, not for narration or reasoning.
```

If your application needs visibility into Claude Fable 5's reasoning, read the structured `thinking` blocks from adaptive thinking, whose output on this model is summarized only.